# How to check a Message Batch with curl on the Claude API

This procedure looks up one batch in the Claude API's Message Batches API from a shell.

**1. Set two variables.** Put your API key in `ANTHROPIC_API_KEY` and the batch's ID in `MESSAGE_BATCH_ID`. The ID is a string like `msgbatch_013Zva2CMHLNnXjNJJKqJ2EF`, and it fills `message_batch_id`, the only path parameter of the Retrieve a Message Batch endpoint.

**2. Send the request.** The key travels as a bearer token in the `Authorization` header.

```bash
curl https://api.anthropic.com/v1/messages/batches/$MESSAGE_BATCH_ID \
    -H 'anthropic-version: 2026-10-21' \
    -H "Authorization: Bearer $ANTHROPIC_API_KEY"
```

**3. Read the progress fields.** The reply is a `BetaMessageBatch` object. This excerpt from the example 200 response shows the fields that matter when checking on a batch:

```json
{
  "processing_status": "in_progress",
  "request_counts": {
    "canceled": 10,
    "errored": 30,
    "expired": 10,
    "processing": 100,
    "succeeded": 50
  },
  "results_url": "https://api.anthropic.com/v1/messages/batches/msgbatch_013Zva2CMHLNnXjNJJKqJ2EF/results"
}
```

Here `processing_status` is `"in_progress"`. The `request_counts` object carries five named counts: `canceled`, `errored`, `expired`, `processing` and `succeeded`. In this example 100 are counted under `processing`, 50 under `succeeded`, 30 under `errored`, and 10 each under `canceled` and `expired`.

**4. Note where the results are.** The example's `results_url` is the same URL that retrieves the batch, with `/results` added at the end. To access the results of the Message Batch, make a request to the URL that this field holds.